The prompt behind a craft brewery's batch-log summarizer looks perfectly clear to the developer who wrote it, yet the summaries keep mixing up which readings matter. She has tried rewording it five times on her own.

A faster check is to borrow a person. Anthropic's key test for prompt clarity is to show the prompt to a colleague who has minimal context on the task and ask them to follow it. If they would be confused, Claude will be too. The test applies to current Claude models, including Claude 4.6 and later models and Claude Haiku 4.5.

She hands the prompt and one log to someone from the sales team. He asks what "flag the odd ones" means and how long the summary should be. Each question marks an instruction that she now spells out in the prompt.